**Q: Our dev container exports `ANTHROPIC_AUTH_TOKEN` but no API key variable. I guess that means I have to pass credentials to the Python client by hand?**

No, leave the constructor empty. A no-argument `anthropic.Anthropic()` client in the Anthropic Python SDK works with three credential sources:

- the `ANTHROPIC_API_KEY` environment variable
- the `ANTHROPIC_AUTH_TOKEN` environment variable
- an `ant auth login` profile

Your container already supplies the second one, so this is enough:

```python
import anthropic

client = anthropic.Anthropic()
```

An explicit form does exist, `anthropic.Anthropic(api_key="your-api-key")`, but it is reserved for situations where you must inject a specific key. For local development, rely on the environment and avoid hardcoding a key.